Agent events, deployment events and deployment run events joined the webhook coverage of Claude Managed Agents on June 30, 2026. They reported lifecycle changes for those three kinds of object. With them, an application could react to a newly published agent version, a paused deployment or a failed scheduled run without polling the API.